**Our AKS pods use Entra Workload Identity to reach the Claude API. The tenant admins lengthened token lifetimes, and now every exchange returns 401. Could those be related?**

They can be. An Anthropic federation issuer, the record of your Microsoft Entra tenant in Workload Identity Federation, limits accepted token lifetime through `max_jwt_lifetime_seconds`. The Claude Console's **Connect workload** wizard sets it to `7500` for the **Microsoft Entra** tile. If a tenant token-lifetime policy or Continuous Access Evaluation (CAE) stretches the pod's `client_credentials` token beyond 7,500 seconds, exchanges fail until you raise that field. Decode the token and compute `exp` minus `iat`. If the result is above 7,500, edit the issuer on the **Issuers** tab of the Workload identity page and increase `max_jwt_lifetime_seconds` to match.